For a course on choosing AI services, an instructor is building a small comparison site. Each Claude Platform feature gets a card with its endpoint and data handling status. The card for the option that makes responses generate more quickly still has an empty HIPAA field.

That option is fast mode, which runs the same model with a faster inference configuration for up to 2.5x higher output tokens per second at premium pricing. Its HIPAA status is eligible: fast mode is eligible for HIPAA readiness. The applicable endpoint is `/v1/messages` with `speed: "fast"`, meaning a Messages API request that opts in to the faster speed.

The neighboring field can be filled in too. Fast mode is eligible for zero data retention (ZDR), with restrictions applying to Covered Models. The card should also say that fast mode is offered on select models only.